**`input` and `tab_id` in browser use tool calls**

In a member call from Claude's browser use tool (`browser_toolset_20260801`), `input` holds exactly the parameters defined for that member. `tab_id` identifies a browser tab, and where it is optional it defaults to the active tab. The `left_click` call below has no `tab_id`, so the application clicks element `ref_3` in the active tab.

```json
{
  "type": "tool_use",
  "id": "toolu_01D7FLrfh4GYq7yT1ULFeyMV",
  "name": "left_click",
  "toolset_name": "browser",
  "input": { "target": { "type": "ref", "ref": "ref_3" } }
}
```